A freelance developer builds apps with an API key from his Claude Console organization. A client asks him for a report of who has been given the Plugins that its employees made, and he plans to test the idea against his own account first.

That test will not work. The Plugins API, which includes List Plugin Shares (`GET /v1/organizations/plugins/{plugin_id}/shares`), is available to Claude Enterprise organizations only. It is not available to Claude Platform (Claude Console) organizations, and it is not available to organizations with HIPAA readiness enabled.

He should confirm two things with the client first: that its organization is on Claude Enterprise, and that HIPAA readiness is not enabled there. If both hold, the report can run with one of the client's keys, such as an Admin API key with the `read:plugins` scope.